A team behind a language-learning app keeps an onboarding wiki full of links to `console.anthropic.com`. A new hire clicks one, lands on `platform.claude.com`, and asks whether something is wrong or whether the whole wiki needs urgent repair.

Nothing is broken. The Claude Console moved to `platform.claude.com` on January 12, 2026, as part of the Claude brand consolidation. Since that date, `console.anthropic.com` redirects automatically to the new address, which is exactly what the new hire saw.

Existing bookmarks and links continue to work through that redirect, so the old wiki entries still take people to the Claude Console. When the team writes new onboarding steps, `platform.claude.com` is the address to use, because it is the Console's current home and matches what people see in the browser.